For a subtitle cleanup tool, Kofi planned two separate hooks: one to touch each Claude request before it leaves and one to examine each reply. He is searching for two registration points.

One function does both jobs. In the Anthropic SDK this is middleware, and the call that forwards the request to the next handler splits it into halves. Whatever precedes that call runs on the way out, where the request can be inspected or replaced. Whatever follows it runs on the way back, where the response can be inspected or replaced. In Python the dividing call is `call_next(request)`:

```python
from typing import Any

from anthropic import Anthropic, APIRequest, APIResponse, CallNext


def both_ways(request: APIRequest, call_next: CallNext) -> APIResponse[Any]:
    print(request.url)  # way out
    response = call_next(request)
    print(response.status_code)  # way back
    return response


client = Anthropic(middleware=[both_ways])
```

The function returns the forwarded call's response or a replacement.